**Q: How do I tell `ant` my GCP project for Claude Models on Google Cloud (Anthropic managed), and prove that it took?**

Supply both a project ID and a workspace ID. Either pass `--google-cloud-project` and `--google-cloud-workspace-id`, or set `ANTHROPIC_GOOGLE_CLOUD_PROJECT` and `ANTHROPIC_GOOGLE_CLOUD_WORKSPACE_ID`. Authentication itself uses Google Application Default Credentials.

To verify, run `ant auth status` and look for `(active)` on the `Google Cloud` row. If you set the IDs with flags, give the status command the same flags:

```bash
ant auth status \
  --google-cloud-project "$PROJECT_ID" \
  --google-cloud-workspace-id "$WORKSPACE_ID"
```

Here `$PROJECT_ID` and `$WORKSPACE_ID` are shell variables holding your values. If the row isn't active, check for an API key, authentication token, configuration profile, or Anthropic's federation variables, which can take precedence.